The USAFacts Government Data Connector is a listing in the Claude marketplace, found at claude.com/marketplace/plugins/usafacts-connector. It connects Claude to government data that USAFacts organizes and maintains. With the connector added, a user can put questions to Claude about the state of the nation. The listing's tagline describes the aim as "Give Claude a better source for government data."